**Q: Our federation rule spans several workspaces. I put `workspace_id` in the Anthropic Terraform provider block expecting it to choose among them. Is that the right place?**

No, the choice is made in the profile file. A federation profile acts in the workspace of its federation rule. When the rule covers all workspaces or more than one, the workspace comes from the `workspace_id` setting in the profile file itself. The provider block's argument of the same name doesn't select it.

Set the target in the profile. You can still keep `workspace_id` in the block as a check, and the provider will stop with an error if the two disagree. This applies unless the profile's only OAuth scope is `org:admin`; such a token is organization-level, and its block can't set `workspace_id`.